**Three Anthropic APIs out of beta, compared**

One Anthropic changelog entry moved three things out of beta together: the Files API, the Skills API, and Enterprise user management. In Anthropic's words, "you can build on all three as stable APIs." The status is shared, but the details announced for each differ.

| | Files API | Skills API | Enterprise user management |
|---|---|---|---|
| Status | Stable | Stable | Stable |
| Endpoints named | `/v1/files` | `/v1/skills` | The Admin API's group and custom role endpoints |
| Header no longer needed | Beta headers | Beta headers | `ce-user-management` |
| Additions announced | Page-based pagination; optional expiration | None listed | None listed |

Enterprise user management is the one whose dropped header is identified by name. Requests to the Admin API that deal with groups or custom roles can now be sent without `ce-user-management`.

The Files API is the one that gained features in the same announcement. The first is page-based pagination, meaning that results are divided into pages. The second is an expiration for a file. Setting it is optional, and once a file has expired, its content can't be retrieved through the API.

For the Skills API, the announced changes are the stable status and the end of the beta header requirement on `/v1/skills`.